A junior analyst at a brokerage has built a spreadsheet with six sheets for a company her team is about to start covering, and she wonders whether anything is missing. Anthropic's anthropics/financial-services GitHub repository has an answer in its equity-research plugin. The quality control checklist of the initiating-coverage skill, which is meant to be verified before an initiation report is delivered, calls for the XLS financial model to have 15+ tabs. It names them: Executive Summary, Assumptions, Historical Financials, Revenue Model, Operating Expenses, Income Statement, Balance Sheet, Cash Flow, Supporting Schedules, DCF Valuation (discounted cash flow), Comps Analysis (comparable companies), Precedent Transactions, Scenarios, Sensitivity Analysis and Charts. She can compare her six sheets against these fifteen names and add the ones her workbook lacks.